**Q: If a user's single sign-on token lapses, I assume the agent's turn gets cancelled and we should resend the message. Right? (Self-hosted Claude Managed Agents 0.20.0, previously 0.17.0.)**

The turn isn't cancelled. Releases after 0.17.0 began closing the client's event stream 1 minute after the single sign-on token expires, but the turn itself continues on the server. Your client also receives no error, so the only sign is that the stream ends.

Recovery takes two steps. First, reconnect with a fresh token. Second, list the session's past events to fill in whatever happened while the client was disconnected. That listing shows what the agent did during the gap, so check it before deciding to send anything again.